**What to store for a bearer token behind a secret reference**

When a bearer token is kept with the self-hosted Agent Proxy for Claude Code and claude.ai holds only `secret:<id>`, the text you store has to be the complete header value. A file or Kubernetes Secret containing the bare token is incomplete. With the token in a shell variable named `TOKEN`, this line from the VM script writes the right content to a temp file:

```bash
printf 'Bearer %s' "$TOKEN" > "$TMP"
```

The part added in front of the token is the `Bearer ` prefix.